**Q: My eval suite takes too long to run on every PR. Is there a lighter version people use for Claude prompts?**

Yes, it's called a smoke eval. You take few enough of the full suite's cases to finish while you wait, and you run them in CI (continuous integration) on each pull request. The score passes or fails a check on that pull request.

Claude Academy's example, recorded in August 2026, used Meridian, a fictional engineering consultancy. Meridian picked 10 of its 50 cases, chosen to cover every kind of project report, and ran them on Claude Haiku 4.5 in about a minute. Its threshold, the lowest passing score, was 88%, so nine of the ten cases had to succeed. Results will differ on newer models.